**Q: The build finished while I was holding Claude's `wait` call. Does the build output go inside the wait result, or in a separate request?**

It goes in its own block within the same message. With async tools on the Claude Messages API, you answer `wait` with an ordinary `tool_result` block in the next `user` message, and you put any late results in that message too. A late result is a further `tool_result` that carries the `tool_use_id` of the earlier, running call:

```json
{
  "role": "user",
  "content": [
    { "type": "tool_result", "tool_use_id": "toolu_02", "content": "A result arrived." },
    { "type": "tool_result", "tool_use_id": "toolu_01", "content": "Build succeeded." }
  ]
}
```

Here `toolu_02` is the wait call and `toolu_01` is the build. The answer to `wait` can't itself be a running result, so never give it `status: "running"`.